`clearAt` and `outputConfig` are found only on `BetaSystemMessageParam`, the beta system message class, in the Claude API PHP SDK for API version `2026-10-21`. If they are passed to `BetaMessageParam::with()` for a user or assistant message, the method drops them. The related enum moved to the same class:

```php
// Before
BetaMessageParam\ClearAt

// After
BetaSystemMessageParam\ClearAt
```

These beta classes are in the `Anthropic\Beta\Messages` namespace.